A freelance translator named Idris hands Claude a browser task on a client's portal. Partway through, the portal shows a page asking for a username and password, and he wonders whether the work has to stop there.

The 1Password integration for Claude, announced in beta on July 16, 2026, addresses this moment. It lets Claude sign in with a user's 1Password logins during browser tasks, and its stated purpose is that a task doesn't stall at a login screen. With the portal's login saved in 1Password, Claude requests it when the login page appears. Idris approves the request with biometrics, 1Password fills the login, and the task can continue. The beta runs in Claude Desktop on macOS, with Claude in Chrome.